Tool name conversion in the Anthropic Java SDK turns a tool class's simple name into the lowercase name that Claude's tool calls carry. The characters around each uppercase letter determine whether an underscore precedes it. One is added after a lowercase letter, so `ParseJSON` gives `parse_json`. One is also added when the letter follows an uppercase letter and precedes a lowercase one, so `MyJSONParser` gives `my_json_parser`. Every other case gets none, including a position after a digit: `S3Upload` gives `s3upload`.